A Claude Tag channel session, meaning Claude's work inside a Slack channel, uses the connections that an admin attached to that channel. A second source of access is possible: Claude can use a member's personal connectors, the ones added to that member's own claude.ai account. This applies only to that member's own tasks in the channel, and only after the member has allowed it.